The student review checklist in the output of `/legal-clinic:draft`, a skill in Anthropic's claude-for-legal repository, lists what to do before showing a draft to the professor. The student reads the whole draft and checks every fact against the client's actual documents, not just the intake notes. Each [VERIFY] flag is resolved with research or struck. Each [FACT NEEDED] flag is filled with verified information, or that part is removed. The student then judges whether the legal theory is the right argument, confirms caption, service and format against current local rules, and completes the clinic's supervision step.